The `expectations` array in `grading.json`, the grader agent's output in Anthropic's skill-creator plugin, lists graded expectations. Each item has `text`, a boolean `passed` and `evidence`. The neighboring `summary` object aggregates them as `passed`, `failed`, `total` and `pass_rate`. The schema's example includes a failed expectation and a summary like these:

```json
{
  "text": "The spreadsheet has a SUM formula in cell B10",
  "passed": false,
  "evidence": "No spreadsheet was created. The output was a text file."
}
```

```json
"summary": {
  "passed": 2,
  "failed": 1,
  "total": 3,
  "pass_rate": 0.67
}
```